# Who does what during an MCP release cycle

Work on a Model Context Protocol (MCP) specification release is divided among several roles. A SEP is a proposal that the Core Maintainers review, and the readiness summary is the public record of SDK status.

**Release managers** prepare each formal review meeting two weeks in advance. With the Core Maintainers they select ready proposals, publish the agenda and proposal links, and invite the authors plus the working group lead or sponsoring Core Maintainer.

**Reviewers, authors, and sponsors** use the week before the meeting. Reviewers comment on the pull request, while authors and sponsors reply and identify what needs discussing.

**SDK maintainers** should start implementing at the moment of a SEP's acceptance and should send any ambiguity in the specification to the author and sponsor while fixes remain mergeable. Their beta release notes state the target specification release, what functionality is available, which gaps are known, and where feedback goes. Together with release managers they maintain the readiness summary, listing SDK versions, conformance results, gaps, owners, and expected resolution dates.

**Maintainers of affected implementations** review each critical fix proposed after hard freeze, which begins 1 month before release. The relevant regression and conformance checks are run, and conformance tests are updated whenever the fix alters observable protocol behavior.

**The primary release manager** closes out a critical fix. After approval and validation the pull request is merged, and this person records the vote, decision, and validation results, informs the SDK maintainers concerned, and revises the readiness summary and release notes.